**Nothing to replace, so nothing went wrong, right?**

*Curious about an edge case. Claude sent my app an edit through the text editor tool, but the string it wanted changed isn't anywhere in the file. Nothing crashed, so I've been reporting success. A teammate says that's a bug.*

Your teammate is correct. With the Claude API's text editor tool (`str_replace_based_edit_tool`), a `str_replace` command that matches no text in the file is an error case. Your application runs the command, so it has to report the miss. Return a `tool_result` in a `user` message with `"is_error": true`:

```json
{
  "role": "user",
  "content": [
    {
      "type": "tool_result",
      "tool_use_id": "toolu_01A09q90qw90lq917835lq9",
      "content": "Error: No match found for replacement. Please check your text and try again.",
      "is_error": true
    }
  ]
}
```